Skills in Claude Code are reusable prompts that you run as slash commands, and they come with a rule of thumb: create one the second time you type a multi-step prompt you've typed before. The easiest way to build a skill is to ask Claude to make it for you:

```
make me a /standup skill that summarizes what I worked on today from git log
```

Afterward, run `/standup` to use it.